A consultant named Oren asked Claude Cowork to brief him on his client meetings and got back agendas that could have fit any client: review progress, discuss next steps. Nothing mentioned the deliverable he had promised two weeks earlier.

His prompt never said where to look. In a Claude Cowork meeting-prep prompt, listing the sources tells Claude exactly what to chase for each meeting, so the brief comes out grounded rather than generic. Oren rewrites the request to name them:

```
For each meeting, pull the context: the last time we met, related Slack threads, attached or mentioned docs, and open items I owe them.
```

Those four sources cover the previous meeting, the conversations around it, the documents involved and his own outstanding commitments. He also adds a connector for each tool he wants Claude to pull from.